**Too many near-identical functions in a repository bot**

A repository bot has grown one function per operation: `create_pr`, `review_pr` and `merge_pr`, with more planned. Its maintainer notices that the list is getting long and that the entries overlap.

The recommended design for Claude API tools is to consolidate related operations into fewer tools. He merges the three into one definition and adds an `action` parameter that selects the operation. Fewer, more capable tools leave less ambiguity about which to select, and the set becomes easier for Claude to navigate.

```json
{
  "name": "manage_pr",
  "description": "Creates, reviews or merges a pull request. Use it for any of these three operations. The action parameter selects which one runs. It does not list pull requests.",
  "input_schema": {
    "type": "object",
    "properties": {
      "action": {"type": "string", "enum": ["create", "review", "merge"]}
    },
    "required": ["action"]
  }
}
```

This entry replaces the three separate ones in the request's `tools` parameter.